Oskar's event-ticketing backend sends many different Claude API calls through one shared response handler. He wants a reliable way for that handler to recognize the reply that comes back after a customer's record has been removed, without comparing URLs.

The `type` field does the job. When the Claude API's Delete User Profile endpoint (`DELETE /v1/user_profiles/{user_profile_id}`) answers, it sends a `DeletedUserProfile` object, and the object's `type` is a fixed value that is always `"user_profile_deleted"`. Oskar can branch on that exact string, with underscores and in lowercase:

```json
"type": "user_profile_deleted"
```

Once the handler sees it, the same object's `user_profile_id` field tells him which `uprof_` profile was deleted.